**Reference card: Claude bash tool compatibility**

The bash tool is the client-side tool with which Claude requests shell commands from an application. Its current version is `bash_20250124`, and its status is stable.

**Supported models by family**

| Family | Model IDs |
| --- | --- |
| Opus | `claude-opus-5-6`, `claude-opus-5-5`, `claude-opus-5`, `claude-opus-4-8`, `claude-opus-4-7`, `claude-opus-4-6`, `claude-opus-4-5-20251101` |
| Sonnet | `claude-sonnet-5-6`, `claude-sonnet-5-5`, `claude-sonnet-5`, `claude-sonnet-4-6` |
| Haiku | `claude-haiku-5-5`, `claude-haiku-4-5-20251001` |
| Fable | `claude-fable-5-2`, `claude-fable-5-1`, `claude-fable-5` |
| Mythos | `claude-mythos-5-2`, `claude-mythos-5-1`, `claude-mythos-5`, `claude-mythos-preview` |

Six of these twenty IDs belong to the Claude 4 generation: four Opus models, one Sonnet model and one Haiku model. Two of the six end in a date, `claude-opus-4-5-20251101` and `claude-haiku-4-5-20251001`, so copy those carefully.

**Platforms**

Seven platform listings mark the tool as stable:

- Claude API
- Amazon Bedrock
- Amazon Bedrock (bedrock-runtime)
- Claude Platform on AWS
- Claude Models on Google Cloud (Anthropic managed)
- Claude Models on Google Cloud (Google managed)
- Microsoft Foundry

Google Cloud appears twice because the Anthropic managed and Google managed offerings are both covered. Amazon Bedrock likewise appears once on its own and once as the bedrock-runtime variant, and Claude Platform on AWS is a further, separate entry.

**Data retention**

The bash tool is eligible for zero data retention, abbreviated ZDR. One caveat goes with that eligibility: restrictions apply to Covered Models. The tool is run client-side, meaning that the commands execute in the developer's own environment.